Anthropic's sales team, reachable at claude.com/contact-sales, is the contact for trials of the Claude API. An organization that is evaluating the API for enterprise use can get in touch with sales and ask about one. This route goes through a conversation with Anthropic because the Claude API provides no self-serve trial and no free tier.